**Checking legal validity before responding to a government**

Making sure that a request is legally valid is the reason Anthropic examines every government demand for user information that it receives. A request arriving from a government is therefore assessed on its own, and not accepted simply because it was submitted. This request-by-request evaluation is one of the commitments in Anthropic's policy for handling governmental requests for user information.